Two routes shorten the part of a Claude API task spent producing output, which is approximately output tokens divided by output speed. One is to generate fewer tokens, thinking included, which carries no added charge. The other is to pay for a lever acting on that same term. A developer comparing them weighs the price of the paid route against the time it saves on the real workload, and checks both against an eval. The paid route is fast mode.